Renaming a tool that Claude sees is a different edit in Java than in PHP when the Claude API's beta tool runner (the SDK helper that runs tools automatically) is in use. A Java developer renames the input class, because the SDK derives the tool name from it in snake case, as when `CalculateSum` becomes `calculate_sum`. A PHP developer changes a string literal, the entry `'name' => 'calculate_sum'` inside the `definition` array given to `BetaRunnableTool`.